# Change ticket: start the restored server on Docker Compose

**Product:** self-hosted Claude Managed Agents, deployed with Docker Compose.
**State:** the backup has been loaded and has taken over the current database's name.

**Questions to answer before work begins**

1. *Has the encryption key been rotated since the backup?* If so, `.env` must carry both keys. Put the newest one in `CMA_STORE__CREDENTIALS_ENCRYPTION_KEY`, and put the one from the time of the backup in `CMA_STORE__CREDENTIALS_ENCRYPTION_KEYS_RETIRING`.
2. *Is the old release earlier than 0.16.0?* Such a release has earlier service and command names, and those replace the current names from this step onward.
3. *Does the stack use `docker-compose.scale.yml`?* That file means the load balancer service, `lb`, has to start along with the server.

**Implementation**

In the first terminal, bring up the server's service and nothing else:

```bash
docker compose up --build -d cma-server
```

For a stack with `docker-compose.scale.yml`, the command becomes:

```bash
docker compose up --build -d cma-server lb
```

Open a second terminal and point the client at the server there. From that terminal, repeat whatever was changed after the backup. The restore has returned agents, environments, vault credentials, and sessions to their backed-up state, so an agent archived in the meantime must be archived again.

**Risk**

Running `docker compose` in the second terminal would pass the client's variables to the server. Keep Compose commands out of that terminal.